**The bare `office_agents` value**

`office_agents`, with no app suffix such as `/excel`, is a value of `product_surface`, the field that identifies a local session's product in the Compliance API for Claude Enterprise organizations. It means the session came from Claude for Microsoft 365 or from a Claude add-in for Google Docs, Google Sheets, or Google Slides, and that the app was not recorded. Nothing else in the response reveals which product it was. Do not assume Claude for Microsoft 365.